**`clear_at: "next_user_message"` for per-turn reminders**

A turn-scoped system message is a `role: "system"` entry in `messages` with `clear_at: "next_user_message"`, and it is where per-turn reminders for Claude Fable 5.1 belong. The feature is in beta and needs the header `mid-conversation-system-clear-at-2026-08-21`. In Python:

```python
messages.append(
    {"role": "system", "content": "Report progress briefly.", "clear_at": "next_user_message"}
)
```

The Claude API clears the message once a later user message exists, so the application leaves it in place. Injecting a reminder and removing it later fails the prefix check, which requires unchanged content before each thinking block, and invalidates the prompt cache from the changed point onward.